Dangling references are a risk in a Custom UI app built on the Zoom Windows Meeting SDK, because the SDK can destroy containers by itself, for example when a meeting ends. To avoid them, the app must set its own pointers to null at the point where the SDK reports the destruction. The Zoom plugin's Virtual Method Implementation Guide makes this mandatory ("You MUST null out your pointers in these callbacks") and locates it in the callbacks of the `ICustomizedUIMgrEvent` interface.